**Q: I thought the only choice for prompt caching was 5 minutes or 1 hour. A colleague says Anthropic tested a third approach on the Fable models?**

Your colleague is right. For sessions that contain pauses, Anthropic measured three settings on Claude Fable 5.1 and Claude Fable 5.2: a cache with the 5-minute duration, a cache with the 1-hour duration, and a 5-minute cache held warm with keep-alive requests.

The third option still uses the 5-minute duration. Every 4 minutes the client sends the cached prefix again, unchanged, with this setting:

```json
"max_tokens": 0
```

Note where the timer begins. The 4 minutes were measured from the moment the previous request started, so the time spent waiting for its response counted toward the interval.